# Questions about running a release gate hook in Claude Code

A release gate is a Claude Code hook that runs before a deployment tool call and allows it, asks for confirmation, or blocks it. In this setup the hook is defined in managed settings (admin-owned policy), and deployment goes through MCP servers.

**Our MCP allowlist names only the deployment servers by URL. Can an engineer still add a local server?**
No. With an `allowedMcpServers` list such as `[{ "serverUrl": "https://deploy.example.com/*" }]`, set together with `allowManagedMcpServersOnly`, every entry is a URL, and servers launched as a command on the engineer's machine are blocked.

**Is delivering the policy from the admin console strong enough?**
It is a client-side control. An engineer can circumvent it on a device outside the organization's management, and it is bypassed when Claude Code uses a third-party provider such as Amazon Bedrock or Google Cloud's Agent Platform. An edit to the locally cached console settings can also take effect at startup and last until the next successful fetch. Delivering the file through MDM to enrolled devices gives stronger enforcement.

**How do we know whether the gate helps?**
Track waiting time at each approval gate as the leading indicator. For the lagging indicator, use the incident tracker to compare gate violations that reached production before hooks with those after.

**What does telemetry record?**
Exporting OpenTelemetry events takes both `CLAUDE_CODE_ENABLE_TELEMETRY` and `OTEL_LOGS_EXPORTER`. A permission decision event then shows when the decision happened, whether the verdict was allow or block, and whether a hook decided.

**Why are some refusals absent from the events?**
The build is the likely reason. Claude Code builds released before mid-November 2026, 2.1.309 included, leave no permission decision record when a managed hook refuses a direct tool call.